**`BetaManagedAgentsBedrockMemoryVersion`**

`BetaManagedAgentsBedrockMemoryVersion` is the object returned by the Retrieve a Memory Version endpoint in the beta Claude API on Amazon Bedrock. It represents one entry in a memory's history on Amazon Bedrock and records a single change along with who made it. In the endpoint's example response, the object has `type` set to `"memory_version"`, an `operation` of `"created"`, and a `created_by` field describing the actor. It is fetched with `GET /anthropic/v1/memory_stores/{memory_store_id}/memory_versions/{memory_version_id}`.